The Contact Center reference (`contact-center.md`) in the Zoom plugin for Claude records where its endpoint data comes from. It gives the base URL of the Zoom Contact Center API and the address of the canonical OpenAPI JSON document:

```
Base URL:     https://api.zoom.us/v2
OpenAPI JSON: https://developers.zoom.us/api-hub/contact-center/methods/endpoints.json
```

The HTTP methods and paths listed in the reference are generated from the `paths` object of that official Zoom API Hub document.